**Getting help with OpenTelemetry trace destinations in Claude Code**

A developer who wants to set up trace destinations with the `ant` CLI, or who needs OpenTelemetry tracing guidance more broadly, has a skill in Claude Code that covers the subject. That coverage was added on October 15, 2026, in Claude Code 2.1.301. The skill holding it is `claude-api`.